Three installs mean three passes through the upgrade steps for a Claude Enterprise MCP tunnel, because the procedure applies to each install of the tunnel stack, whether that install runs on Kubernetes or Docker Compose. A pass verifies the release, rebuilds any self-built images, prepares the release and applies the change. Applying the change doesn't finish the pass. One step remains, which is making a tool call to test the tunnel.